An admin for a property-management assistant wants to move a workspace off the company's own Google Cloud bucket. She expects this to be a pure storage change, but in the Claude Console the option she wants can't be selected.

She is on the workspace's Data retention page, looking at the **Anthropic managed** card. When that card can't be selected, the organization's policy for new workspaces has to be changed first.

The choice also affects more than storage. The bucket is customer-owned storage for Enterprise Frontier Safeguards (EFS), a Claude Platform beta. Selecting either **Anthropic managed** or **Legacy ZDR** (Legacy Zero Data Retention, shown only if listed) takes the workspace off EFS. The **Anthropic managed** card can also turn Anthropic Human Review back on. The page's other route is selecting another bucket under **Sealed Safety Data storage**, which calls for a talk with the Anthropic account team first.